**I'm auditing our Claude API keys through the Admin API and want to know which workspace each belongs to. Some keys show no workspace at all. Are those the ones in the default workspace?**

No. In Claude API version `2026-10-21`, a key's workspace is found in `scope.workspace_id`, which holds the workspace ID even when that workspace is the default one. A key scoped to the organization has no `scope.workspace_id`, so your audit should handle that field being absent and shouldn't count such keys as default-workspace keys.

Also confirm that you're reading the right field. API keys no longer return the top-level `workspace_id` in version `2026-10-21`, so code that still looks there finds nothing for any key.